**How options in the Rust SDK keep the caller in control**

A caller must be able to switch a client-level setting off for a single request, which is why on/off options take both values. Likewise, a value chosen on purpose wins over the environment unless the caller asks otherwise. Contradictory states are avoided by seeking one multi-valued setting in place of two clashing ones, and duplicates of an existing option or function are not added. Names get reviewed before shipping because release fixes them, and defaults appear in doc comments. Anthropic lists these under "Options" in the anthropic-sdk-rust CLAUDE.md.